A logistics software vendor provisions workspaces from a Java service and is porting the job to Go. One shipping client holds its own bucket, and the developer needs to know which setting makes a new workspace belong to that client and how each language spells it.

In the Claude Platform Admin API call that creates a workspace with Enterprise Frontier Safeguards (EFS), the field that links the workspace to a customer is `user_profile_id`. Its value is the customer's user profile ID. The capitalization varies by SDK:

| SDK | Field name |
| --- | --- |
| Java | `userProfileId` |
| PHP | `userProfileID` |
| C# | `UserProfileID` |
| Go | `UserProfileID` |

The port therefore changes `userProfileId` to `UserProfileID`. The value deserves a check before the call, because the customer on a linked workspace can't be changed or removed later.